**Troubleshooting Claude in Amazon Bedrock: limits, failures and routing surprises**

The entries below apply to Claude in Amazon Bedrock on the `bedrock-mantle` endpoint, which serves the Messages API.

**Traffic has outgrown its limits.** Work out which limit is involved. For tokens per minute (TPM), accounts start at 2 million input TPM, and requests for as much as 5 million input TPM and 500,000 output TPM need no further approval from Anthropic. Requests-per-minute (RPM) limits are enforced by AWS, and AWS Support handles changes to them.

**Calls fail and the cause is unclear.** Look in CloudWatch and CloudTrail, since both receive logs from the service. Anthropic's advice is a rolling retention of 30 days or more for activity logs, which supports this kind of investigation. To escalate, contact your AWS account team or AWS Support, and give them your AWS account ID plus the `request-id` of each failed response.

**Someone asks who sets the data retention rules.** Amazon Bedrock governs data handling here, and the details are in Data protection in Amazon Bedrock.

**The price is higher than expected.** Check the endpoint type. A regional endpoint, which resolves to the one AWS region that you name and serves data-residency requirements, carries a 10 percent premium. The global endpoint routes dynamically across available regions for maximum availability and has no premium.

**Claude Managed Agents seems to follow different rules.** It has a separate endpoint, client, setup and permission policy defaults on Amazon Bedrock. Neither the `bedrock-mantle` unsupported-feature list nor the Messages API region table applies to it.